**Q: Postmortem help: the agent called our `ask_finance` tool as instructed, then issued the store credit seconds later. Is that a bug in Claude Managed Agents?**

No. That can happen in a session with async tools, the beta feature where the agent calls tools from scripts. Your `ask_finance` tool is a custom tool that asks a person a question, and such a tool doesn't stop the agent's other work. While it sat unanswered, nothing held back the tool that issues the credit.

Move the safeguard onto the action. You have two options: set `always_ask` on the tool that performs it, or have your own code that performs it check for the approval first. Either way, the control sits on the step that moves the money, so the credit doesn't depend on the agent choosing to wait.